**What a chat interface must do with Claude Sonnet 5.6 responses**

A front end that sits idle until text arrives should show progress and guard against timeouts once it runs on Claude Sonnet 5.6. The same advice holds for apps built on LiteLLM and for apps that stream thinking summaries. Responses also include thinking blocks, which the parsing code has to handle. When the interface is meant to present the model's thinking text, or its text between tool calls, the developer sets the thinking display.